Old keys deserve attention when a Claude Console organization starts managing its IP allowlist with the beta Admin API: Console Admin API keys that predate this use should be deleted once nothing uses them, like any other key. The ones still in service belong in a secrets manager. Some automation can avoid holding a key at all. If a job runs on a platform that has an identity provider, it can authenticate with a short-lived token, which it gets through WIF.